**Start, Build, Scale: I keep seeing these names on the Claude API. Are they different price plans?**

They are usage tiers, and what separates them is rate limits, which affect how many requests you can make. Start has entry-level limits for getting going. Build raises them for applications that are growing. Scale offers the highest standard limits and targets production workloads.

Prices stay the same across all three: every standard tier pays the published model rates, so Claude Opus 5.6 input is $4 USD per million tokens on Start and on Scale alike. If Scale's limits are too low for you, or you want a custom pricing arrangement, contact Anthropic's sales team at claude.com/contact-sales.